An Enterprise user who wants Claude Code to keep working in a cloud VM after the laptop closes needs one of two seat types: a premium seat or a Chat + Claude Code seat. The feature those seats unlock is the cloud session. Outside Enterprise, it is offered to people on four plans, namely Pro, Max, Ultra, and Team.